**Q: I want Claude Opus 5 at its highest effort but with thinking off. Allowed?**

A: No. On Claude Opus 5, thinking can be disabled only at effort `high` or below. Sending this with effort `xhigh` or `max` returns a 400 error:

```
thinking: {"type": "disabled"}
```

That was a breaking change from Claude Opus 4.8. Effort was introduced as the primary control for steering Claude Opus 5 at its July 24, 2026 launch, with the full ladder of `low`, `medium`, `high`, `xhigh`, and `max`. The `max` level is meant for capability-critical work. Either keep thinking enabled at `xhigh` or `max`, or use `low`, `medium`, or `high` when you turn it off.